**Q: After I update a memory store through the Claude API, what comes back? Just a status code, or the store itself?**

You get the store. The beta Update a Memory Store endpoint, `POST /v1/memory_stores/{memory_store_id}`, returns a `BetaManagedAgentsMemoryStore` object, which represents the named, workspace-scoped container for agent memories. The example 200 response, with placeholder values, carries eight fields, and its `type` is `"memory_store"`:

```json
{
  "id": "id",
  "archived_at": "2019-12-27T18:11:19.117Z",
  "created_at": "2019-12-27T18:11:19.117Z",
  "description": "description",
  "metadata": {
    "foo": "string"
  },
  "name": "name",
  "type": "memory_store",
  "updated_at": "2019-12-27T18:11:19.117Z"
}
```

That gives you `name`, `description` and `metadata` to inspect, alongside the `id` and the three timestamps.